`uploads` and `outputs` are two separate directories under `/mnt/session/` in the sandbox of a Claude Managed Agents session (beta). Mounted files are found in the first: a resource with the `mount_path` value `/data.csv` is readable at `/mnt/session/uploads/data.csv`. These mounted files are read-only copies. The second directory works in the other direction: whatever the agent writes to `/mnt/session/outputs/` shows up in the Files API list scoped to that session, shortly after the agent finishes writing it.